**Is there a way in Managed Agents to open a site to the web tools only, while keeping code in the sandbox away from it?**

Not through `allowed_hosts`. With `limited` networking in a Claude Managed Agents (beta) cloud environment, that one list serves both purposes: `web_fetch` and `web_search` need the target hosts on it, and any host you add for those tools is also open to the sandbox.

The boolean flags offer no side door either. `allow_package_managers` and `allow_mcp_servers` add no hosts for the two web tools. So if `allowed_hosts` lists nothing, no `web_fetch` call returns a page and no `web_search` call returns a search result, whatever those flags say. Add only hosts you accept the sandbox reaching too.